**I'm swapping the model and the thinking mode in one pull request. Any defaults that could surprise me?**

Check two on the Claude API when a move to adaptive thinking (`thinking.type` `"adaptive"`) comes with a model change.

One concerns visibility. Claude 4.7 and later models, such as Claude Opus 5.6, return empty thinking text until `display` is set to `"summarized"`. Set it if your app shows thinking text.

The other concerns context and cost. Claude 4.6 and later models keep thinking blocks from earlier turns in the context and bill them as input. Claude Haiku 4.5 strips those blocks, so an app leaving Claude Haiku 4.5 for Claude Sonnet 4.6 or a later model begins paying input tokens for earlier thinking that used to be dropped.